A plant manager at a small machine shop has an hour free to set up new software and dreads a long questionnaire about shifts, suppliers and standards. Most of those answers, she suspects, are already sitting in spreadsheets and PDFs on the shared drive.

The Claude for Manufacturing plugin (in anthropics/claude-plugins-official) is built on that same suspicion. Its `onboarding` skill, which begins when she says "set us up", has a Step 2 called bulk document intake. The reasoning given is that a plant almost always has the answers to half the interview already, in documents nobody thought to hand over. So the step asks for those documents up front and has Claude read them. The interview that follows then becomes *confirm or correct*: where a file already gave an answer, she says whether it is still right instead of supplying it from memory.